**Briefing: Anthropic's guide to preparing for AI-driven code modernization**

On September 23, 2026, Anthropic published "How to prepare for AI-driven code modernization projects" by Jonah Ezekiel and Lexie Tonelli. The article belongs to Notes from the Field, a series in which Anthropic forward deployed engineers share best practices inspired by real customer deployments. Its subject is how to organize Claude Code modernization projects for critical systems and regulated enterprises.

**Main argument.** The authors report that modernizations once scoped as multi-year, all-hands efforts can now finish in months or weeks, while the organizational work on either side often remains the same. Every change to a critical banking system, for example, must pass through change management, review and approval. Those processes were built on the assumption that a human wrote each change and a human would review each diff. When agents accelerate the writing, the bottleneck moves from producing changes to mobilizing the organization around them.

**The six steps.**

1. Define the target, meaning the stack and behavior the new code must have.
2. Create the certificate, the conditions a change must meet to count as correct.
3. Set the promotion policy, the route certified changes take into production.
4. Put the prerequisites in place: environment, CI/CD, review capacity and approvals.
5. Build and refine the agentic workflow.
6. Run the modernization, proving the workflow end to end on a small partition of the codebase and then scaling.

**Where Claude Code does the work.** The agentic workflow in step 5 is a custom Claude Code dynamic workflow. It distributes the modernization across many smaller parallel subagent workstreams, and those workstreams produce the changes. The workflow is built around the outputs of the first three steps: the target, the certificate and the promotion policy.